**We add a domain to `web_fetch` through a session update and get a 400. Is updating domain lists mid-session unsupported in Claude Managed Agents?**

The likely cause is the domain you added. In a Managed Agents (beta) environment with `limited` networking, every `allowed_domains` entry on an enabled web tool has to fall within the environment's `allowed_hosts`. An entry outside that list produces a 400 error, both when you create a session and when a session update adds the entry. Deployments behave differently: a session started by a deployment, on its schedule or through a manual run, is created despite the mismatch. Its tool then returns nothing from hosts outside `allowed_hosts`, so a deployment run that starts cleanly is no proof that the two lists agree.